**I run an in-house red team. What evidence does Red Team Access in Claude's Cyber Verification Program call for?**

Prepare all of the following:

- **Proof of your organization's security program:** the cybersecurity section of your latest annual report, a current ISO/IEC 27001 certificate or SOC 2 Type II report, or a paid bug bounty program that has run at least 12 months. Critical infrastructure operators can also use a sector security obligation.
- **Team details:** name, lead, and approximate headcount.
- **Authorization:** confirmation that someone with authority over the systems authorizes each test in advance.
- **One of:** offensive security certifications (such as OSCP, GPEN, or CREST Registered Tester), public evidence like research or conference talks, or a redacted internal test report.

Critical infrastructure operators also need their sector registry listing. Approval isn't guaranteed.